**When saving a Managed Agents session's output files locally, what should I name them? The listing has a handy `filename` field.**

Name them by `f.id`. The `filename` on a file listed for a Claude Managed Agents session is untrusted, so it must never serve as a filesystem path. A safe TypeScript layout makes one directory per session, builds each path from the file ID, and mentions the filename only in a log line:

```typescript
import fs from "fs";

const outDir = `session_files/${session.id}`;
fs.mkdirSync(outDir, { recursive: true });

for (const f of files.data) {
  if (!f.downloadable) continue;
  const resp = await client.beta.files.download(f.id);
  const outPath = `${outDir}/${f.id}`;
  fs.writeFileSync(outPath, Buffer.from(await resp.arrayBuffer()));
  console.log(`Saved ${f.filename} to ${outPath}`);
}
```

`files` is the result of a session-scoped `client.beta.files.list` call. The log message still tells you which name corresponds to which saved ID.